While writing a retrospective, an engineering manager at a game studio needs the name and creation date of a Workspace her team retired last spring. Her listing of the organization's Workspaces doesn't show it at all.

The cause is a default in the Claude API's List Workspaces endpoint, `GET /v1/organizations/workspaces`. It omits archived Workspaces unless asked. The boolean query parameter `include_archived` controls this, and its default is `false`. Setting it to `true` adds the archived Workspaces to the response.

```bash
curl "https://api.anthropic.com/v1/organizations/workspaces?include_archived=true" \
    -H 'anthropic-version: 2026-10-21' \
    -H "Authorization: Bearer $ANTHROPIC_API_KEY"
```

A Workspace object in the response carries fields such as `name`, `created_at` and `archived_at`, which cover what she is looking for. The parameter still applies when she filters by `ids[]`, so she keeps `include_archived=true` even when asking for that Workspace by its ID.